**QuickNode endpoint security tools**

The QuickNode connector for Claude provides four tools concerned with endpoint security. Its Claude marketplace listing, which says users can configure security controls from natural language, names them as follows:

```
list-endpoint-security
update-endpoint-security-options
create-security-rule
delete-security-rule
```

Two of the names refer to an endpoint's security and its security options, and the other two refer to creating and deleting security rules.